Multiple compactions inside one request are possible in the Claude Messages API when server tools, web search for instance, are combined with threshold compaction (beta `compact-2026-01-12`). Two things govern whether this happens: the configured token threshold and the amount of output produced. The reason lies in timing, since the API tests the compaction trigger as each sampling iteration begins, not just once for the request.